**What `allowed_hosts` must exclude on a cloud identity entry**

The `allowed_hosts` list of an `aws_credentials` or `gcp_access_token` entry names the hosts that sessions can call as the cloud identity of Claude Code's self-hosted Agent Proxy. Five kinds of host must stay out of it:

* secret and key stores
* identity services
* AWS CloudFormation
* services that run commands as the caller
* shared hosts

The rule holds whether or not you set `SELF_HOSTED_AGENT_PROXY_BLOCK_DANGEROUS_CLOUD_CALLS`, the environment variable that adds best-effort blocks on calls that can expose secrets, cloud credentials, or the proxy's machine.